Channel-only access is an exception to Claude Tag's order of precedence, the sequence of Bundle levels that Agent Proxy checks in an Anthropic-hosted environment. A Slack channel that has it cannot use Bundle credentials from its workspace or from any wider level, such as Slack defaults or the organization. One consequence involves allow entries, the Bundle rules that let requests through: a request from such a channel matching both an allow entry and a credential can be sent without the credential. The Claude Tag API that manages these entries is in beta and restricted to Claude Enterprise organizations.